**Q: New to this. What's the standard npm setup for the QuickDesign command-line tool, and do I need a particular Node version?**

Install @quickdesign/cli globally, then run its one-time bootstrap:

```bash
npm install -g @quickdesign/cli
quickdesign init
```

Together these steps install the `quickdesign` binary and copy the Claude Code skill into `~/.claude/skills/quickdesign/`. The README calls this npm route best for standalone CLI users and for scripted or CI use.

Node.js 18.17 or later is required. That minimum applies to both install routes, this npm one and the Claude Code plugin marketplace one.

If you want one-shot use and would rather skip a global install, `npx` works too:

```bash
npx -y @quickdesign/cli init
```